Multi-Factor Authentication, Credential Management, Single Sign-On and Organization Accounts, Approved Users, Gateways, Customer-Operated Credential Systems, Revocation, Offboarding, and Network Egress all remain mandatory for a government customer with Specialized Access in Anthropic's Cyber Verification Program. That holds even when the customer has an equivalent national scheme or a FISMA Authority to Operate with an annual independent Inspector General assessment against NIST SP 800-53. Such an authorization stands in for only three requirements, namely Managed Devices and Malware Protection, Background Checks, and Incident Procedure, and anything outside them continues to apply under the Government Entities provision.